**File response or API response: which one wins?**

*Our older process answers Safety Cases with a file, and I'm adding an API integration alongside it. I'd expect the newest submission to override the earlier one.*

It works the other way around. A response to a Safety Case can arrive through the Safety Cases API (beta) or as a file, and Anthropic counts the first one, whichever route it took. A response closes the Safety Case, so a later submission can't correct it. Through the API, repeating the same response returns 200 and changes nothing, while any other valid response to the closed case returns a 400 error with `error.details.error_code` set to `case_closed`. While both processes are running, decide which one answers each case so the intended finding arrives first.